# Troubleshooting: A Maven Project Cannot Find the Anthropic SDK for Java Classes

**Symptom.** Java code that uses `AnthropicClient`, `AnthropicOkHttpClient`, `MessageCreateParams`, `Message` or `Model` does not compile because the names are unresolved.

**Check the Maven dependency.** These classes come from the Anthropic SDK for Java, so the project has to declare that library. Compare the build's entry with this one, which installs version 3.27.0, and look for typing slips in the group ID or artifact ID:

```xml
<dependency>
  <groupId>com.anthropic</groupId>
  <artifactId>anthropic-java</artifactId>
  <version>3.27.0</version>
</dependency>
```

**Check the two client imports.** The client type and the class that creates it sit in different packages. `AnthropicClient` belongs to `com.anthropic.client`, while `AnthropicOkHttpClient`, which offers `fromEnv()`, is one level deeper in `com.anthropic.client.okhttp`. Importing both from the same package leaves one of them unresolved.

```java
import com.anthropic.client.AnthropicClient;
import com.anthropic.client.okhttp.AnthropicOkHttpClient;
```

**Check the message imports.** Three classes used for a message request share the package `com.anthropic.models.messages`. Both `models` and `messages` are part of the path.

```java
import com.anthropic.models.messages.Message;
import com.anthropic.models.messages.MessageCreateParams;
import com.anthropic.models.messages.Model;
```

**Check the Java version.** If the dependency and all five imports match and the build still fails, confirm which Java version the project uses. The minimum supported by the Anthropic SDK for Java is Java 8, and later versions also qualify.